**New to AgentCore Gateway here. What is a "target", and why do the tool names have a run of underscores in the middle?**

For Claude Managed Agents on Amazon Bedrock (beta), MCP tools come through an Amazon Bedrock AgentCore Gateway. A target is whatever you place behind that gateway, for instance an AWS Lambda function or an MCP server of your own.

The gateway builds each tool's name by joining the target's name and the tool's name with three underscores:

```text
<target>___<tool>
```

A target named `tickets` with a tool named `search_tickets` therefore yields `tickets___search_tickets`. Count the underscores in the separator: it takes three, not one or two. The combined name is the one to use in an MCP toolset's `configs` entries (C#, Go: `Configs`).